**Q: Where does the Claude org Analytics API report connector usage for people working in Chat and Cowork unified?**

Look at `AnalyticsConnectorChatCoworkUnifiedMetrics` in the Claude platform's organization Analytics API. It describes a connector's use in Chat and Cowork unified on one day, in two parts: `chat` holds the connector's use in chat conversations, and `sessions` holds its use in Cowork sessions. Each kind of use also has its own object. `AnalyticsConnectorChatCoworkUnifiedChatMetrics` covers a connector's use in chat conversations, and `AnalyticsConnectorChatCoworkUnifiedSessionsMetrics` covers its use in Cowork sessions. In both cases the activity is what was recorded while members had Chat and Cowork unified turned on.